Once running work is stopped on a Kubernetes deployment of self-hosted Claude Managed Agents, and before the new release migrates the database, you save an encrypted copy of that database. A patch release, where only the third version number changes, has no migration and can skip this. Otherwise, choose an unused output name with the old release's number, keep the public key `cma-backup.agepub` in the current directory, and pipe `pg_dump` into `age`:

```bash
set -o pipefail
PGSSLMODE=require pg_dump -d '<connection-string>' -Fc \
  | age -r "$(cat cma-backup.agepub)" -o cma_server-<old-version>.dump.age
```